**Finding out why a console helper script didn't run in Claude Code**

When Claude Code in the terminal stops using the organization's gateway or base URL, or sends telemetry without the expected headers, a script from the Enterprise Admin Console may not have run. The first symptom points to the **Helper script** and the second to the **OTLP headers helper script**. In both cases the reason is available on the developer's side, inside Claude Code, through this command:

```
/status
```